The dcf-model skill in Anthropic's anthropics/financial-services repository brings terminal value back to the present by dividing it by one plus the weighted average cost of capital (WACC), raised to the final period. That final period accounts for timing. For a 5-year model built on the mid-year convention, in which cash flows are assumed to occur mid-year, the skill sets it to 4.5.

```
PV of Terminal Value = Terminal Value / (1 + WACC)^Final Period

Where Final Period accounts for timing:
5-year model with mid-year convention: Period = 4.5
```